**Q: When does it make sense to use Airtable for Claude?**

Its listing in the Claude marketplace answers this in one sentence: "Airtable for Claude is ideal anytime you need quick access to structured internal data to inform your conversation." That is the listing's own claim about the Airtable connector, which links Claude conversations to data kept in Airtable. The situation it describes has three parts: the data is structured, it is internal, and you want it quickly so that it can shape what you are discussing with Claude. The same listing says the connector brings operational data and context into the flow of a conversation, where you can ask questions about it and analyze it.